`disableDeepLinkRegistration` ("Disable claude:// deep-link handling") is a boolean key of Claude Desktop on third-party (3P) deployments, false by default and available since version 1.6889.0. Turned on, it stops external apps and websites from opening Claude Desktop through claude:// links. It has a side effect: the Claude tab then offers no sign-in to a connector that a plugin brings, because that sign-in returns to the app by a claude:// link.